**Q:** First week with Claude Managed Agents. My agent asked for a custom tool called `lookup_order`, my Python code ran it, and now I'm holding a string. Is there some callback whose return value gets picked up?

**A:** In an event loop that you write yourself, you deliver the output by sending an event to the session. The event type is `user.custom_tool_result`, and it goes through `client.beta.sessions.events.send` in the Anthropic Python SDK:

```python
client.beta.sessions.events.send(
    session_id=session.id,
    events=[
        {
            "type": "user.custom_tool_result",
            "custom_tool_use_id": "sevt_abc123",
            "content": [{"type": "text", "text": "Order 1182 has shipped."}],
        }
    ],
)
```

Replace `sevt_abc123` with the `id` of the `agent.custom_tool_use` event that requested the tool. Run the tool and send this event only for a call that was allowed or that you approved. The server answers denied calls itself.